**Q: How do I get Claude Tag to reach our GitHub from the engineering channel? It doesn't seem to have it, and I can't tell whether that's my job.**

What you need is a connection. In Claude Tag, connections link a channel to tools the team already uses, such as GitHub, Google Drive, a CRM, or the team calendar. Whoever manages Claude Tag for the channel decides which tools the channel is connected to and sets them up, so that is the person to ask when a tool you need is missing.

After GitHub is connected to the channel, it works the same for everyone who asks there. Claude acts in it under its own account, with the access the channel was given.